A publisher's tool translates long technical handbooks, and the developer stitches several responses together because one Claude Fable 5.1 reply tops out at 128K tokens on the synchronous Messages API. She would prefer a single response of around 200k tokens.

The Message Batches API allows up to 300k output tokens when a request carries this beta header:

`output-300k-2026-03-24`

The models listed as supporting it are Claude Opus 5.5, Claude Opus 5, Claude Sonnet 5.5, Claude Sonnet 5, Claude Haiku 5.5, Claude Opus 4.8, Claude Opus 4.7, Claude Opus 4.6 and Claude Sonnet 4.6. Claude Fable 5.1 does not appear on that list. To drop the stitching, she would pick one of the listed models, submit the translations through the Message Batches API, and include the beta header.